Hannah volunteers as the technical person for a community theater. Her Zoom Team Chat bot works in testing, and she wants to know which settings the live version needs. The Zoom plugin's chatbot setup example in Anthropic's knowledge-work-plugins repository gives a production `.env`, the file of environment variables that the server loads at startup:

```bash
# Production .env
ZOOM_CLIENT_ID=your_production_client_id
ZOOM_CLIENT_SECRET=your_production_client_secret
ZOOM_BOT_JID=v1abc123xyz@xmpp.zoom.us  # Production Bot JID
ZOOM_VERIFICATION_TOKEN=your_production_token
ZOOM_ACCOUNT_ID=your_account_id

PORT=4000
NODE_ENV=production
```

The client ID and secret are what the sample uses to get the chatbot's access token, and the verification token is what it uses to check webhook signatures. `ZOOM_BOT_JID` holds the production Bot JID. Compared with the example's development file, the variable names are the same and the port stays `4000`, and `NODE_ENV=production` is the one added line.